**Possible loss of the watermark in OpenAI SDK calls to Claude**

Text that Claude generates for an OpenAI SDK request might not carry the text watermark, depending on the model and on the request's settings. In the Claude API's OpenAI SDK compatibility layer, the risk arises when a request moves either of two parameters away from the Claude API's default value. Anyone counting on the watermark should send neither one. The two parameters are `temperature` and `top_p`.